**From JSON tool definition to vector**

A tool definition for Claude is a structured JSON object holding a name, a description and parameters. Because of that structure, "Tool search with embeddings", a Python recipe in the Claude Cookbook, takes two steps to make tools searchable by meaning. It begins by converting each definition into a text representation that a person can read. Next it generates an embedding vector, which captures the text's meaning as numbers, from each of those texts. The model that performs this second step is SentenceTransformer's all-MiniLM-L6-v2.